**How to call Delete Invite in the Claude API**

Delete Invite, one of the Claude API's beta organization endpoints, is called by sending an HTTP DELETE request to this URL:

```
https://api.anthropic.com/v1/organizations/invites/{invite_id}
```

Replace `{invite_id}` with the ID of the invite. The call removes that organization invite, and it is meant for an invite whose state is still pending.